Someone who wants the Linear OAuth app, the agent and webhook, the env vars and `bun run dev` handled in a working order can let Claude lead the setup. After `cd managed-agents/linear` and `bun install`, the developer runs `claude "walk me through setting this up"`, and Claude follows the instructions in `skill.md`. This is the guided path of the Linear × Claude Managed Agents quickstart in the claude-quickstarts repository.